# Worked Example: A Read-Only Code Review Agent

This example builds a Claude Code plugin agent by the rules of the agent-development skill in Anthropic's plugin-dev toolkit. An agent is one Markdown file. Its YAML frontmatter must carry `name`, `description`, `model` and `color`, may carry `tools`, and sits above a body that serves as the system prompt.

```markdown
---
name: code-reviewer
description: Use this agent when [conditions]. Typical triggers include [scenario 1 in prose], [scenario 2 in prose], and [scenario 3 in prose]. See "When to invoke" in the agent body for worked scenarios.
model: inherit
color: blue
tools: ["Read", "Grep", "Glob"]
---

You are [agent role description]...

## When to invoke

- **[Scenario name].** [What the situation looks like and what the agent should do.]
- **[Scenario name].** [Same.]
```

The name `code-reviewer` is one of the skill's good examples, along with `test-generator`, `api-docs-writer` and `security-analyzer`. A name such as `helper` is rejected as too generic, `my_agent` fails because underscores are not allowed, `-agent-` starts and ends with a hyphen, and `ag` is shorter than 3 characters.

In the `description`, all three required parts are present: the triggering conditions, a brief prose summary of typical trigger scenarios, and a pointer to the "When to invoke" section.

Blue suits this agent because the skill assigns blue and cyan to analysis and review. Its other pairings are red for critical and security work, magenta for creative and generation tasks, yellow for caution and validation, and green for success-oriented tasks.

The `tools` array is the skill's set for read-only analysis. An agent that generates code would use `["Read", "Write", "Grep"]`, a testing agent would use `["Read", "Bash", "Grep"]`, and full access would mean `["*"]` or no `tools` field at all.